A communications officer copies wiki announcements into an internal newsletter and finds that the links point nowhere once the HTML is outside the wiki.

She fetched the Confluence Cloud page with `body-format=view`. That format is rendered HTML with macros expanded and relative URLs, and the confluence-api skill's endpoint reference in Anthropic's claude-tag-plugins repository calls it "Best for reading." For her purpose `export_view` fits, since it is like `view` but has absolute URLs:

```
GET /api/v2/pages/12345?body-format=export_view
```

Three more read-only formats exist. `anonymous_export_view` is the export view as seen by an anonymous user, and `styled_view` is the view with inline styles. `editor` is the internal editor format, which the reference says to avoid. All five are for reading only; `storage` and `atlas_doc_format` are the formats that can be both read and written.